**Amazon Ads and Walmart Connect in Adspirer Retail Media Ads: A Comparison**

Adspirer Retail Media Ads, a plugin on the Claude marketplace, manages campaigns on two retail advertising platforms. Its listing first describes the agent's campaign work in general and then says that Walmart Connect campaigns run the same way.

**The general workload.** According to the listing, the plugin does keyword research, handles match types, and builds product and category targeting. It takes converting search terms from the search term report and prunes the negative keywords and ASINs (Amazon's product identifiers) that drain budget. On the spending side, the listing says it manages bids, placement multipliers and dayparting, the scheduling of ads by time of day. It also paces spend across the day and moves budget toward whatever is converting. It writes and refreshes ad copy and headlines, and it flags anything that needs a human call.

**What is named for Walmart Connect.** Here the plugin runs Sponsored Products campaigns across Walmart Marketplace. These come with item-level targeting and with keyword and bid management. Budget pacing and wasted-spend controls are the same as for Amazon Ads.

**How the tools line up.** The plugin provides eight tools. Four carry a platform in their name, as a read and write pair for each:

| Platform | Read | Write |
|---|---|---|
| Amazon Ads | `amazon_ads_read` | `amazon_ads_write` |
| Walmart Connect | `walmart_ads_read` | `walmart_ads_write` |

The other four name no platform: `activate_ad_accounts`, `get_connections_status`, `get_tool_schema` and `get_usage_status`.